An editor checking a freelancer's piece on battery technology wants to trace each claim back to the strand of research it came from and the sources behind it. A one-paragraph overview is too compressed for that job. The freelancer worked with the research-agent demo in Anthropic's repository anthropics/claude-agent-sdk-demos, whose `/summarize` slash command includes a part called Detailed Findings by Topic:

```markdown
### 3. Detailed Findings by Topic
For each research note:
- Topic/subtopic covered
- Main findings
- Key sources used
```

A research note is a file of findings that one of the demo's Researcher subagents saves to `files/research_notes/`. The command tells Claude to go through every note and report three things about it: the topic or subtopic it covers, its main findings, and the key sources it used.